The request parameter `output_config` carries a `format` field that turns on JSON outputs in the Claude Messages API. JSON outputs control the format of Claude's response by holding it to a JSON schema that you supply. On a direct `messages.create()` call, the parameter has this shape:

```
output_config: {format: {...}}
```

`output_config.format` is the canonical API-level parameter for the feature. A response that finishes normally is valid and parseable, while a refusal or a response cut off at `max_tokens` may not match the schema. In a CMEK organization, JSON outputs are not available for Claude Fable or Claude Mythos models.